"Omnichannel Customer Support - Chatway", a customer support plugin in the Claude marketplace, names four uses of AI in its listing. Users can have AI answer questions from their knowledge base, and they can use it to triage and assign conversations. The listing also says that AI can be used to hand off to human agents and to analyze support trends.